**One review for a whole block of code**

Kwame, a platform engineer, turns on Code Mode in Claude Code and wonders whether each tool call inside Claude's code will be checked separately. He uses auto mode, the permission mode where a classifier model reviews actions in his place.

With Code Mode on, the code that Claude writes goes to the classifier once, before it runs. The tool calls inside that code don't go to the classifier.

For control over individual calls, Kwame uses permission rules. A `deny` rule still blocks a call, and an `ask` rule such as `Bash(git push *)` still requires a prompt. These rules have a gap that he needs to account for: Claude can run Bash commands in forms the rules don't match, so a rule doesn't catch every way of running the same command.